In an SSH or WSL session of the Claude Code desktop app, an HTML preview might appear in the Browser pane with none of its scripts running, and on Claude Desktop v7.37095.0 or later the Files pane might show an HTML file as code. Both behaviors follow from the organization blocking external browsing through the managed setting `disableBrowserExternalNavigation` with the value `true`. The previews themselves are still available; script execution is what stops.